Marcus, a backend developer, asks Claude Code for an interactive tool to try out regular expressions against sample log lines. He wants to know what process will turn that request into something on his screen.

The playground skill in Anthropic's claude-plugins-official repository gives Claude four steps for building a playground, which is a single HTML file with controls, a live preview and a copyable prompt. First, Claude is to identify the playground type from the request. Second, it loads the matching template from `templates/`; regex work falls under `templates/data-explorer.md`. Third, it follows that template. If a topic fits no template cleanly, the instruction is to use the closest one and adapt it. Fourth, after writing the HTML file, it runs this command to launch the file in the user's default browser:

```
open <filename>.html
```